Per-question cost on a tax-basics explainer fell after its developer told Claude to answer in three sentences at most. The product owner is ready to approve the change from the cost chart alone.

The chart shows half of the decision. A brevity cap in a Claude prompt saves money through shorter replies, so users receive less text. That makes it a tradeoff against reply quality and not a free win.

The developer should compute the median reply length on the eval before and after the cap, and report that change alongside the saving:

```
cost per case:        before -> after
median reply length:  before -> after
```

With both lines in view, the owner can judge whether shorter explanations still serve people who are working out a deduction. The choice belongs to the owner, and the developer's job is to surface it.